**Designing questions for AskUserQuestion**

AskUserQuestion is the tool that a Claude Code slash command uses to put multiple-choice questions to the user while it runs. Each question carries the question text, a short header and a set of options, and each option has a label and a description. The interactive-commands reference in the plugin-dev plugin's command-development skill (anthropics/claude-plugins-official) gives five best practices for writing these questions.

First, the question should be clear and specific, with no ambiguity. Second, the header should be concise: 12 characters at most, for clean display. Third, the options should help the user, which means clear labels and descriptions that explain the trade-offs. Fourth, the count should be appropriate, with 2-4 options per question and 1-4 questions per call. Fifth, the questions should come in a logical order so that they flow naturally.

The reference's Progressive Disclosure practice, which starts simple and gets detailed only as needed, supplies an opening question that stays inside these limits:

```markdown
Question: "How would you like to set up?"
Header: "Setup type"
Options:
  - Quick (Use recommended defaults)
  - Custom (Configure all options)
  - Guided (Step-by-step with explanations)
```

"Setup type" is ten characters long, and three options fall within the recommended range. The answer also decides what comes next. Quick applies the defaults and asks minimal questions. Custom goes through all available configuration questions. Guided asks its questions with extra explanation and offers recommendations along the way.